**Q: I'm new to this. Does the Promptless plugin give Claude any way to hand off a documentation job and then check on it, and what are those tools called?**

The Promptless plugin on the Claude marketplace lists six tools with "task" in their names:

- `submit_documentation_task`
- `get_task_status`
- `list_recent_tasks`
- `wait_for_task_update`
- `send_task_message`
- `answer_task_question`

The names point to what you are asking about. One submits a documentation task. Three concern following tasks: getting a status, listing recent ones and waiting for an update. The last two are for sending a message on a task and answering a task question. These six sit in the Promptless tool list beside the plugin's documentation tools and its suggestion tools.